**My team keeps saying "build a research agent", but how do I tell whether a task really suits one?**

Check the task for two traits. Research agents built with the Claude Agent SDK excel when both are present. First, the information isn't self-contained: the question alone doesn't hold the answer, so the agent must gather it from external systems such as search engines, databases or APIs. Second, the best workflow emerges during exploration: you can't fix the steps ahead of time, because what to look up next depends on what was just found.

Competitive analysis, technical troubleshooting, literature reviews and investigative journalism all fit. For example, whether an agent studying a company should search financials or regulatory filings depends on what it discovers about the business model.